A data-quality analyst wants a list of transactions that lack a fiat value, with spam included. His draft link also spells out every other on/off switch as turned off, and he wonders whether that is needed.

It is not. The tres-ledger-link skill in the TRES Finance plugin for Claude Code lists seven boolean filters for TRES Finance ledger URLs: `showSpam`, `missingFiat`, `failedTransactions`, `nonTaxableType`, `missingCostBasis`, `internalTransactions` and `ignoreFee`. Each one appears in the URL only when it is `true`. The skill says never to emit `=false`, because `false` is already the default. The analyst's link needs just two parameters:

```
?showSpam=true&missingFiat=true
```

The skill's checklist adds a related rule: if the `activities` filter includes `SPAM`, `showSpam=true` is set as well so the link is self-contained.